A history lecturer has a thesis chapter sitting in an Overleaf project and also needs slides for a talk. She sees a part of a Claude plugin that might help and wonders at what point it applies: at the start of the job, or after the documents are built.

The part is latex-to-pdf, one component of the LaTeX to PDF plugin in the Claude marketplace. Its description says to use it "before writing or compiling LaTeX", so it belongs at the start. Compiling means turning LaTeX typesetting files into a PDF. The description gives examples: someone wants a resume, CV, cover letter, paper, thesis, report or Beamer slides (slides made in LaTeX) as a PDF, or has a .tex file or an Overleaf project to compile. Both of the lecturer's jobs match, the chapter as an Overleaf project to compile and the talk as Beamer slides.